Getting Claude-generated content onto a plant's existing SharePoint or BI dashboard takes a manual step: a person copies the content and pastes it in. Having a real command-center page of this kind does not give a skill permission to write there. That rule comes from `shared/command-center.md`, the file that defines command-center pages (the Sales, Quality, Operations and Supply Chain pages a run feeds) for Claude for Manufacturing, a plugin in the anthropics/claude-plugins-official repository. Under it, the plugin's part ends at producing the content.